The trust store of the proxy's machine decides which hosts Claude Code's self-hosted Agent Proxy can verify. To trust a host whose certificate comes from a private certificate authority (CA), add that CA's certificate to the machine's trust store and then restart the proxy. When the proxy runs in a pod, the private CA goes into the trust store of the container image.